Claude connects to the tools in a sales team's revenue stack, meaning the software the team uses to run its deals. Anthropic's Claude for sales page lists tools like Salesforce, HubSpot, Gong, Fireflies, Clay, ZoomInfo, Apollo, Outreach, Docusign, and the user's email and calendar. The stated benefit is that users don't have to copy-paste, switch tabs, or re-explain context. For the two CRMs, Claude reaches Salesforce through Salesforce's connector and HubSpot through the HubSpot connector.